**Turning an SSH remote into a GitHub link for Claude Code's status line**

A status line script that links to GitHub from Claude Code's bottom bar needs an HTTPS address and a short label. The address is built by replacing the `git@github.com:` prefix with `https://github.com/` and dropping `.git` from the end; the label is the basename of that address. Both derive from the output of `git remote get-url origin`. This Python version falls back to the model name alone if that command fails:

```python
try:
    remote = subprocess.check_output(
        ['git', 'remote', 'get-url', 'origin'],
        stderr=subprocess.DEVNULL, text=True
    ).strip()
    remote = re.sub(r'^git@github\.com:', 'https://github.com/', remote)
    remote = re.sub(r'\.git$', '', remote)
    repo_name = os.path.basename(remote)
    link = f"\033]8;;{remote}\a{repo_name}\033]8;;\a"
    print(f"[{model}] 🔗 {link}")
except:
    print(f"[{model}]")
```